Omitting `speed` is the correct way to write a fast mode request for Claude Fable 5.2 in Claude in Microsoft Foundry. The choice of deployment selects fast mode there, so the parameter that the Claude API uses for it doesn't belong in the request. The option exists for deployments hosted on Anthropic. Fast mode traffic should be directed to a deployment with the dedicated model ID `claude-fable-5-2-fast`.